**Gateway login fails from WSL2, a container, or a VPN pool**

Running Claude Code's `/login` inside a container or WSL2, over a VPN address pool, or on an outside network can give the machine an address beyond the range declared for the Claude apps gateway. Sign-in is then refused with `Claude Code only signs in to <host> from inside its declared network <block>`, followed by the connecting IP. Retrying from the host operating system on your network is the usual fix. When that IP is public space your organization owns, an administrator can widen the block, no further than `/8`, in the `gatewayInternalNetworks` managed setting.